How many times will an agent rework its output before it stops trying? An operations manager asks this about a Claude Managed Agents deployment that drafts weekly reports. Her engineer reads the figure from the `anthropic_beta_deployments` data source of the Anthropic Terraform provider, where `items.initial_events.user_define_outcome.max_iterations` is the number of eval→revision cycles before giving up. The default is 3 and the maximum is 20.

```hcl
data "anthropic_beta_deployments" "active" {
  status = "active"
}

output "cycles" {
  value = data.anthropic_beta_deployments.active.items[0].initial_events[0].user_define_outcome.max_iterations
}
```

The value belongs to the `user_define_outcome` event, one of the events sent to each session immediately after creation, and this example assumes that the first event of the first deployment is such an event. The attribute is a read-only Number in the data source.